**ES modules, explicit returns and React practices in one plugin**

ES modules (JavaScript's standard module format), function declarations with explicit returns, and React best practices appear together in a Claude plugin marketplace listing on claude.com. They are named there among the established coding standards that an autonomous agent observes as it simplifies code for clarity, consistency and maintainability. The agent that follows these conventions, while keeping all original functionality unchanged, is Code Simplifier.